Annotations and other descriptions of tool behavior in the Model Context Protocol (MCP) should be considered untrusted, with one exception: descriptions obtained from a trusted server. This guidance belongs to MCP's Tool Safety principle, which holds that tools, the functions servers offer for an AI model to execute, represent arbitrary code execution and must be handled with appropriate caution.